**Q: I use a screen reader with the Claude Code extension for VS Code. Is there a quick way to jump to the latest message, and can I handle always-allow permission choices from the keyboard?**

Claude Code 2.1.268 added a feature for each of these, aimed at keyboard and screen reader users of the VS Code extension. The command "Claude Code: Focus last message" moves keyboard focus to the newest message in the conversation. For permissions, the Left and Right arrow keys now change where an always-allow permission rule is saved.